A technical lead at a consultancy oversees several client projects built on different agent frameworks. One team works in LangChain, another in crewAI, and a third scripts everything from the terminal. She wants to add web search to all of them without each team working out the wiring alone.

You.com Agent Skills, a plugin in the Claude marketplace on claude.com that supplies You.com skills for web search, research with citations and content extraction, offers guided integrations for this situation. Its listing names eight targets: the Vercel AI SDK, Claude Agent SDK, OpenAI Agents SDK, crewAI, LangChain, Microsoft Teams.ai, direct REST API, and bash CLI. Her LangChain and crewAI teams each have a matching guide, and the terminal-based team can follow the bash CLI integration. A project that uses none of the named frameworks can take the direct REST API route.